An input like "CEO of Figma" does not say who the person is, so the person must be identified before enrichment can begin. For ambiguous input of this kind, the enrich-lead skill in the Apollo plugin for Claude Code and Cowork puts a search ahead of the enrichment step. It instructs Claude to use relevant title and domain filters with the tool `mcp__claude_ai_Apollo_MCP__apollo_mixed_people_api_search`, and to move on to enrichment afterward.